**`--load-churn` and sessions that fail to open**

`--load-churn`, the MCP Inspector load mode in which each worker keeps opening and closing sessions, doesn't treat a session that fails to open as a call error. Such a failure does feed the early stop, the safeguard that ends a run once failures pile up instead of filling the window with them. A server that turns away every session therefore brings the run to a halt in about a second.